**`additionalProperties` beside `max_tokens` and `output_config` in Ruby**

`additionalProperties` is a JSON Schema keyword, and it keeps its camelCase spelling inside the schema hash of a Claude Ruby SDK request. `max_tokens` and `output_config` are request parameters, and those are written in snake_case. Both styles appear in a single structured outputs call, where the schema determines the shape of Claude's response.

```ruby
client.messages.create(
  model: Anthropic::Model::CLAUDE_OPUS_5_6,
  max_tokens: 1024,
  messages: [{ role: "user", content: "Extract the sender: From Dana, re: renewal." }],
  output_config: {
    format: {
      type: "json_schema",
      schema: {
        type: "object",
        properties: { sender: { type: "string" } },
        required: ["sender"],
        additionalProperties: false
      }
    }
  }
)
```

Each object in a raw schema sets this keyword to `false`.